**Sharing content versus isolating work in Claude Code**

When the same reference material or invocable workflow should be available across many contexts, Claude Code's answer is a skill, which packages reusable instructions, knowledge, or workflows. When the need is to keep work apart from the main conversation, as with a task that reads many files, parallel jobs, or a specialized worker, the feature to use is a subagent. That worker operates in a context of its own, and a summary is all that comes back from it.